Quarter-end arrives, and Dewi, an analyst at a retail chain, needs token figures for January through March. Her team's tool calls the legacy Claude Enterprise endpoint `GET /v1/organizations/analytics/usage_report` with a `read:analytics` API key, and she planned to give it only a start date.

A start date alone will not cover three months. The optional `ending_at` parameter is the exclusive end of the range, and leaving it out ends the range at the earlier of now and `starting_at` + 31 days. No range may span more than 31 days. Dewi sends one range per month, and because the end is exclusive, each `ending_at` can serve as the next `starting_at`:

```
GET /v1/organizations/analytics/usage_report?starting_at=2026-01-01T00:00:00Z&ending_at=2026-02-01T00:00:00Z
GET /v1/organizations/analytics/usage_report?starting_at=2026-02-01T00:00:00Z&ending_at=2026-03-01T00:00:00Z
GET /v1/organizations/analytics/usage_report?starting_at=2026-03-01T00:00:00Z&ending_at=2026-04-01T00:00:00Z
```

For a new integration, `GET /v1/organizations/analytics/usage` is the recommended endpoint.